**Once the default key is restored, does the whole bucket go back to the original encryption?**

*For a few days our Google Cloud Storage bucket had a different default key. I reapplied the setup, and the Enterprise Frontier Safeguards attach works again. My understanding was that everything in the bucket now uses the original key.*

That understanding is wrong for anything written during those days. Setting the default key back leaves existing objects alone: whatever was written under the other key is still encrypted with that key. So keep the other key enabled, even though it's no longer the bucket's default. The restored default is what Anthropic checks at each attach, comparing it with the key the bucket had at activation. Enterprise Frontier Safeguards on Claude Platform is in beta.